Grand jury subpoenas receive no standard triage in Anthropic's claude-for-legal litigation-legal plugin: the instruction to Claude is to stop and flag them for escalation. A civil investigative demand brings a note that regulator-specific norms apply, plus a recommendation of outside regulatory counsel. Other subpoenas lead to an offer to create a matter, usually accepted since subpoenas are almost always material enough to track, and a missing legal hold with subpoena scope triggers an immediate handoff to `/legal-hold --issue`. These rules close Step 9 of the subpoena-triage skill.